**Q: New to Claude Code. It ran a task on its own and gave me a summary saying it's done. Where do I begin checking?**

Begin with the diff, meaning the actual changes to your files, and not with Claude's summary of what it did. There are two steps, in this order.

First, run the code review command in Claude Code. It walks the changes and flags issues:

```
/code-review
```

Then read the changes with your own eyes:

```
git diff
```

The order of summary and diff matters because a summary can read perfectly well while the run touched a file you didn't expect. The summary won't tell you about that file, but the diff will show it.